Rerunning the installer until it works is the habit of an intern at an event-staffing agency, who is connecting the shift roster to Claude. An MCP tunnel in Claude Enterprise gives a better starting point: when its setup component fails, it logs `init failed` together with the cause. On Helm, this command shows the log:

```bash
kubectl -n mcp-tunnel logs job/mcp-tunnel-setup
```

An install with another name uses that name in place of `mcp-tunnel`.

If a status such as 401 comes after `registering certificate`, the status determines which fix applies. The intern corrects the cause and then runs setup again, unless that particular error calls for a different step. A 400 for an archived tunnel is one such exception, because it requires setting up a new tunnel.